**Worked example: meta-summarizing a long sublease with Claude Opus 5.6 in Python**

Meta-summarization splits a document into chunks, summarizes each chunk with Claude, and merges the results. This code uses the Anthropic Python SDK. It assumes `client = anthropic.Anthropic()` and a helper, `summarize_document(text, details_to_extract, model, max_tokens)`, that summarizes one piece of text in a single request. `details_to_extract` is a list of strings naming the aspects to cover.

```python
def chunk_text(text, chunk_size=20000):
    return [text[i : i + chunk_size] for i in range(0, len(text), chunk_size)]


def summarize_long_document(
    text, details_to_extract, model="claude-opus-5-6", max_tokens=16000
):
    details_to_extract_str = "\n".join(details_to_extract)

    chunk_summaries = [
        summarize_document(
            chunk, details_to_extract, model=model, max_tokens=max_tokens
        )
        for chunk in chunk_text(text)
    ]

    final_summary_prompt = f"""
    You are looking at the chunked summaries of multiple documents that are all related.
    Combine the following summaries of the document from different truthful sources into a coherent overall summary:

    <chunked_summaries>
    {"".join(chunk_summaries)}
    </chunked_summaries>

    Focus on these key aspects:
    {details_to_extract_str}

    Provide the summary in bullet points nested within the XML header for each section. For example:

    <parties involved>
    - Sublessor: [Name]
    // Add more details as needed
    </parties involved>

    If any information is not explicitly stated in the document, note it as "Not specified". Do not preamble.
    """

    response = client.messages.create(
        model=model,
        max_tokens=max_tokens,
        system="You are a legal expert that summarizes notes on one document.",
        messages=[
            {"role": "user", "content": final_summary_prompt},
        ],
    )

    return next(block.text for block in response.content if block.type == "text")
```

Suppose the text has 300,000 characters. With the default `chunk_size` of 20,000 characters, `chunk_text` returns 15 chunks. The function makes 15 calls to `summarize_document` and then one merging call to `client.messages.create`.

The merge prompt encloses the joined partial summaries in `<chunked_summaries>` tags and lists the wanted details again. It requests bullets under an XML header for each section, "Not specified" for anything not explicitly stated, and no preamble. The last line returns the text of the first content block whose type is `text`.